Telling a live Claude Managed Agents deployment (an agent configured to run autonomously, beta API) from an archived one takes two fields. Both kinds report the same computed value, `"active"`, so a check on that value alone treats archived deployments as live. The distinguishing field is `archived_at`, which is null until the deployment is archived and a timestamp afterwards. Code that reads the object returned by `POST /v1/deployments` should therefore require `status` to be `"active"` and `archived_at` to be null. The only other value that `status` can hold is `"paused"`.

```json
{ "status": "active", "archived_at": null }
```